**Q: Two of us disagree about whether a block in our Claude API prompt matters. What's the cheapest experiment to settle it?**

A two-cell ablation on your eval. One cell runs the cleaned prompt opener alone, and the other runs the cleaned opener plus the suspect block. Compare cost and your quality gate, the quality bar you hold fixed while reducing cost. The comparison tells you whether the block is load-bearing.

In a measured case testing a forced-reasoning ritual, the two cells landed within 2% of each other on cost and tied exactly on the held quality gate. The conclusion was that the ritual was dead weight at the scale the test could detect. Keep that qualifier in your own write-up, and know your noise bar from repeat runs of the unchanged configuration.